**How many subagents should I budget for per session with Claude Fable 5.2?**

There's no fixed rate to plan around, because the amount of delegation depends on your harness and your tasks. A subagent here is a separate agent that the model starts through a tool in order to hand off work.

Anthropic's testing showed both ends. On short tasks with a minimal subagent tool, Claude Fable 5.2 rarely started one. Inside an agentic coding product whose prompts invite delegation, it delegated readily. To guess where your setup falls, look at how long your tasks are, how the subagent tool is described, and whether your system prompt, skills or agent files encourage the model to delegate.